A school-lunch supplier's reporting agent needs three skills: one written in its own repository, one uploaded by another department, and Anthropic's spreadsheet skill. The developer assumes each needs a lookup script.

Files for `ant apply` accept all three forms directly. A relative path points at another project file, and the CLI fills in the real ID. A resource the files don't manage is named by its ID (`agent_...`, `skill_...`), so the other department's `skill_...` value is simply added to the list. Any other value goes to the Claude API as written:

```yaml
skills:
  - ../skills/menu-costs
  - {type: anthropic, skill_id: xlsx}
```

Paths also work inside objects. In a deployment's `resources` entry, other keys such as `access` are kept:

```yaml
resources:
  - path: ../memory_stores/suppliers.yaml
    access: read_write
```